`initial_events` is an optional array in the Claude Managed Agents (beta) session create request, holding events to send at creation. When it is left out, the request registers the session but starts no work. The developer then delegates a task by sending a user event, such as `user.message`, to the session. Supplying the first event through `initial_events` instead creates the session and starts its work in one call.